A contributor who wants to add a review rule for the hand-written code of the `ant` CLI has one place to put it: under the heading "This repository's own rules". Everything outside that heading is written by a generator, so an edit there has to be made in the generator instead. Both the generated part and the repository's own part sort issues into those that reviewers report as Important, alongside functional bugs, and those that they leave unreported. The file organized this way is REVIEW.md in the anthropics/anthropic-cli repository.